**Architecture decision record: limiting spend for a dependency-upgrade agent**

*Context.* The agent runs Claude Opus 5.6 through many tool calls to upgrade packages and fix broken builds. We want it to wrap up cleanly as it nears a token target, and we also want a limit that is actually enforced.

*Option A: a task budget alone.* A task budget is a beta feature that gives Claude a token allowance for a whole agentic loop and shows it a running countdown. It is a soft hint. Claude Opus 5.6, like other supported models, might occasionally go past it when abandoning an action midway would be more disruptive than completing it. This option cannot promise a cost or latency ceiling.

*Option B: a task budget plus `max_tokens`.* The budget supplies the pace, and `max_tokens` is the absolute per-request ceiling against runaway generation. A response that reaches it is cut off with `stop_reason: "max_tokens"`.

*Option C: Claude Managed Agents.* Task budgets do not exist there. Spend is capped with session budgets, whose amount is given in cents ("500" means $5). Claude Code and Cowork also lack task budgets, so neither can host this design.

*Decision.* We chose Option B, on the Messages API.

*Consequences.*

- Every budgeted request carries the beta header `task-budgets-2026-03-13` and names a model that supports task budgets. Support varies by platform, so the model must be rechecked if we change hosts.
- `task_budget.total` never goes below 20,000 tokens, since every supported model answers a smaller value with a 400 error.
- The loop checks for `stop_reason: "max_tokens"` and treats that response as truncated.
- A later move to Managed Agents means replacing the task budget with a session budget.